Telling queued from processed by way of `processed_at`, dealing with interrupts, managing credentials, avoiding file-mount pitfalls, and reconnecting to a stream losslessly are client-side concerns when building on Claude Managed Agents (beta). They sit on top of the basics, shown per language: how a persistent agent is created, a session started, events streamed, and tool confirmations handled. Claude gets guidance on both layers from the `claude-api` Agent Skill.